Strong AI diligence statements, the disclosures that explain how an AI tool such as Claude took part in a piece of work, share three characteristics. They are specific about what the AI was used for. They describe the review process that a human carried out. They also make clear who is accountable for the final product.